A museum audio-guide startup prototyped its "how Claude chose this tour" view directly against the Claude API. Its production systems run on Google Cloud, and a merger may later bring in a team working on AWS and another on Microsoft's platform. The lead engineer wants to know whether the view depends on where Claude is accessed.

The view relies on streaming thinking summaries: a request with `display` set to `"summarized"` in the `thinking` field streams a summary of Claude's reasoning and then the answer. The feature has stable status on all of these platforms:

- Claude API
- Claude Models on Google Cloud (Anthropic managed)
- Claude Models on Google Cloud (Google managed)
- Amazon Bedrock
- Amazon Bedrock (bedrock-runtime)
- Claude Platform on AWS
- Microsoft Foundry

Both Google Cloud options qualify, so does each of the three AWS routes, and none of the seven is a beta.